**Delay between retries in anthropic-java: fixed, or something else?**

The delay isn't fixed. Between attempts, the Anthropic Java SDK waits as long as the `retry-after` header of the Claude API response says. Otherwise it uses a short exponential backoff, meaning the wait grows from one retry to the next. Suppose a request returns 429 Too Many Requests with a `retry-after` header: the SDK pauses for the time that the header gives and then tries again. These waits happen inside the automatic retries, which number up to two by default, so you don't have to write sleep logic for them.